One of the nine launch partners of the Claude Partner Network reseller program rebuilt a 20-year-old project management system for a construction company in seven months, according to Anthropic. Anthropic offered the project as an example supporting its statement that partners in Japan and Korea, the program's two launch countries, had delivered some of the most sophisticated Claude deployments.